Soon after passing 75% of the weekly 7-day limit, or 90% of the 5-hour limit (sometimes as early as 75%), a Claude for Government user sees a notice above the message box in Chat, Cowork and Code. This requires Claude Desktop 19.56994.0 or later. Once a limit is actually hit, the app names it and gives its reset time. The notice says nothing about the organization's credit balance or spend cap, since it tracks only the user's own limits, and during a large task the limit may arrive first. These notices are the usage limit warnings.